A script that downloads a plugin version's archive from a Claude Enterprise organization and also checks a Git marketplace before connecting it has just one read scope that covers both jobs. The download is a `GET` in the Plugins API, so three scopes would permit it, including `read:org_audit` and, while the Compliance API is on, `read:compliance_org_data`. Neither of those two permits marketplace validation. The read scope that handles every `GET` endpoint plus validation is `read:plugins`.